**`actor.email_address`**

`actor.email_address` holds the user's email address, as a string or null, in the legacy Claude Enterprise report `GET /v1/organizations/analytics/user_cost_report`. Most users who are no longer members of the organization or its associated organizations still have their address returned. The value is null when the account has been deleted, and null for system-minted service accounts, which have no person's mailbox behind them; check `name` for those. It can also be withheld, and therefore null, for a former member.